`${CLAUDE_PLUGIN_DATA}` is a variable added in Claude Code 2.1.78 for a plugin's persistent state. State kept there survives plugin updates, and `/plugin uninstall` prompts the user before deleting it. The same version added frontmatter support for three fields on plugin-shipped agents (agents that come packaged with a plugin): `effort`, `maxTurns` and `disallowedTools`.